**Code review question: a teammate wants to add streaming to our Claude ticket classifier in Python. The function only runs two regexes on the reply. Was leaving it off in Anthropic's example an oversight?**

No, it was deliberate. Anthropic's ticket routing deployment example passes `stream=False` because the code parses the entire response at once. The classifier takes Claude's complete text, then pulls the summary out of the `<summary>` tags and the intent out of the `<intent>` tags.

```python
message = client.messages.create(
    model="claude-haiku-5-5",
    max_tokens=2048,
    output_config={"effort": "low"},
    messages=[{"role": "user", "content": classification_prompt}],
    stream=False,
)
```

Since your function also extracts its values from the finished reply, the same reasoning covers it.